**Q: I'm curious what Anthropic's legal plugin expects in a template for answering data subject requests. Is there a checklist of some kind?**

There is. The `/legal-response` skill in Anthropic's Legal Productivity Plugin names five key elements for a template that answers a data subject request (DSR), for example a request to access, delete or correct personal data:

- a reference to the applicable regulation (GDPR, CCPA, etc.)
- a specific timeline for response
- identity verification requirements
- the rights of the data subject, including the right to complain to a supervisory authority
- contact information for follow-up

In the skill's example DSR template, the timeline appears as this line, with a variable for the date:

```
We will respond substantively by {{response_deadline}}.
```

The skill assists with legal workflows and does not provide legal advice.